Amara's onboarding tool for a staffing firm collects details about a new hire in stages. It sends four prompts, then four more, then a final four, all in one tool call. Recruiters chatting with Claude say that the last couple of prompts never show up, while her logs show them cancelled.

Her remote MCP server uses elicitation, the Model Context Protocol feature for asking the person for input mid-call. She stayed within four requests per `input_required` result and well under nine rounds, where a round is one such result plus the call that answers it. A third limit caught her. In a Claude chat conversation, on specification version 2026-07-28, a server should keep to 10 requests in one tool call, counting all rounds together. Past 10, Claude can cancel further requests without showing them. Her twelve requests need trimming to 10 or fewer, for example by merging two pairs of forms.